**Q: I assume the package-usage skill in Claude's Pulumi plugin only looks at the dependencies of the one stack I'm working in. Correct?**

No, its scope is wider than a single stack. The `package-usage` skill in the Pulumi plugin for Claude works across a Pulumi organization. It tracks which stacks in that organization use a specific package, and it tracks the versions at which they use it. The plugin's listing gives cross-stack audits as one use. Another listed use is identifying package versions that are outdated or unmaintained across many stacks. A question such as "which of our stacks use this package, and on what version?" is the kind that `package-usage` is meant to answer.